`initSDK(config)` and `isInitialized()` are two methods of the Zoom Meeting SDK React Native wrapper that share a return type. The Wrapper API Reference in the partner-built Zoom plugin for Claude gives `Promise<boolean>` for both, meaning each returns a promise that resolves to true or false. They differ in their input, since `initSDK` accepts a config and `isInitialized` accepts nothing.

```ts
initSDK(config): Promise<boolean>
isInitialized(): Promise<boolean>
```